# How to find, open and annotate an issue in a Canopy build

These steps draw on scenarios 5, 8 and 10 of the final integration test in `prompts/canopy/BUILD_PLAN.md`, which specifies the JIRA-like app Canopy in the archived repository anthropics/riv2025-long-horizon-coding-agent-demo. They describe behavior that the plan requires.

1. **Review the shortcuts.** Press ? to open the keyboard shortcuts reference, and Escape to close it.
2. **Create an issue.** Press C, fill in the form and submit with Cmd+Enter.
3. **Search globally.** Cmd+K opens global search, which must match a partial issue summary. Selecting a result opens the issue detail.
4. **Filter.** In the Backlog, a quick filter for "frontend" should leave only the labeled issues. The advanced filter accepts queries like this one:

   ```
   priority = High AND labels = "urgent"
   ```

   Save it as "High Priority Urgent" and reopen it from the sidebar or dropdown.
5. **Work on the board by keyboard.** G then B goes to the Board, arrow keys move between cards, Enter opens issue detail and Escape closes the panel. M assigns the issue to you, / focuses the filter input, and Cmd+[ collapses the sidebar, then expands it when pressed again.
6. **Comment.** In an issue's detail panel, open the Activity tab and add a comment. It must carry a timestamp, gain an "edited" indicator after its text is changed, and render markdown.
7. **Check the log.** The Activity tab must show the issue's creation, and changing the status or the assignee must add a logged entry.